The Code Modernization Playbook is a guide that Anthropic publishes on claude.com for IT and engineering organizations. By its own description, it delivers "actionable strategies for identifying high-ROI modernization opportunities that align with strategic business objectives." ROI stands for return on investment, so the guide's stated subject is how to find the modernization projects that pay back well and also serve what the business is trying to achieve.